Get Plugin Marketplace is a beta organization endpoint of the Claude API that retrieves one plugin marketplace, meaning a place where Plugins live, by its ID. The ID goes into the URL path in place of the `{marketplace_id}` placeholder, and the HTTP method is GET:

```
GET /v1/organizations/plugin_marketplaces/{marketplace_id}
```

The same path called with POST is a different operation, Update Plugin Marketplace.